The property that identifies a tool call in a C# reply to Claude Managed Agents (beta) depends on the kind of reply. A custom tool call that pauses for approval shows this well, because it can receive both kinds. The verdict, `"allow"` or `"deny"` in `Result`, travels in `BetaManagedAgentsUserToolConfirmationEventParams` under `ToolUseID`. The tool's output, with `Content` and `IsError`, travels later in `BetaManagedAgentsUserCustomToolResultEventParams` under `CustomToolUseID`.

```csharp
// Reply 1: the decision
var decision = new BetaManagedAgentsUserToolConfirmationEventParams { ToolUseID = call.ID, Result = "allow" };
// Reply 2: the outcome, sent after the tool has run
var outcome = new BetaManagedAgentsUserCustomToolResultEventParams
{
    CustomToolUseID = call.ID,
    Content = [new BetaManagedAgentsTextBlock { Text = "lookup failed: timeout" }],
    IsError = true,
};
```